**Which calls forward unknown parameters, and which ones swallow them?**

*An undocumented field I added goes through on a POST, but on a DELETE it seems to evaporate with no error. What's the rule in the TypeScript SDK?*

The Anthropic TypeScript SDK usually places extra parameters in the body of a `POST` request or in the query of a `GET` request. Two kinds of calls discard them silently: `DELETE` requests, and methods that have no query or body parameters of their own. `client.messages.batches.retrieve()` belongs to the second kind.

On those calls, supply a `query` or `body` request option as the last argument:

```typescript
client.messages.batches.retrieve(id, {}, { query: { baz: "value" } });
```

Both options overwrite what they target. `query` replaces any query parameters that the method sends, so include those as well, and `body` replaces the whole body.